**Q: What permission does Claude apps gateway need to reach Claude models on Google Cloud's Agent Platform, and is the IAM grant enough by itself?**

Give the gateway a dedicated service account and grant it `roles/aiplatform.user`:

```bash
gcloud iam service-accounts create claude-gateway --display-name="Claude apps gateway"
SA="claude-gateway@${PROJECT_ID}.iam.gserviceaccount.com"

gcloud projects add-iam-policy-binding "$PROJECT_ID" \
  --member="serviceAccount:${SA}" --role="roles/aiplatform.user" --condition=None
```

How the gateway gets that identity depends on where it runs. On Cloud Run you attach the service account directly, and on GKE you bind it through Workload Identity.

The role alone isn't the whole job. After granting it, enable the Claude models for the project in Model Garden, which is a separate step in the Google Cloud example deployment.